A sports-statistics site keeps all its infrastructure on AWS. Its match-recap agents run on a self-hosted Claude Managed Agents server, and the developer wants model calls to use the AWS account and its existing roles, with no separate Claude API key to manage.

Amazon Bedrock is the inference provider (the destination for model calls) that fits. Put this in the server's settings file:

```yaml
inference:
  provider: bedrock
  region: us-east-1
```

This sample holds no credential. The server signs its calls with whatever the AWS SDK's default credential chain finds on the host. In a deployment, that can be a task role or a pod identity. On a workstation, it can be `AWS_PROFILE` or `AWS_ACCESS_KEY_ID`.

The developer can therefore test on a laptop with `AWS_PROFILE` and deploy with a task role. On Docker Compose, any such variable has to be passed to the server.